Marcus, a delivery driver, is curious about his family's past but has never built a tree, holds no genealogy subscriptions and doesn't want to sign up for anything new. He remembers his grandmother's full name and little else. The marketplace listing for the AncestralFire plugin says that this is enough: users can start free right in chat by naming 1–2 grandparents, with zero external accounts needed. His cousin, who has researched the family for years, has other routes open to her. According to the same listing, she could bring a GEDCOM file instead, or a FamilySearch tree, which is optional. From any of these starting points, the plugin is meant to help them learn about their ancestors' lives, places and stories.